`audiences` is a list in the issuer entry of a self-hosted Claude Managed Agents server's single sign-on setup, and its order matters to the server's browser console. The console checks every token against the first entry of the list. Because the console signs people in through the identity provider application registered for the terminal login, that application's audience has to come first.